A credit analyst moving into equity work must estimate what borrowing costs a manufacturer. The company has no credit rating that he can find, though it has bonds outstanding and publishes full accounts.

Anthropic's financial-services GitHub repository addresses this in the `dcf-model` skill of its model-builder plugin, which builds discounted cash flow (DCF) valuations. The skill lists three ways to determine the pre-tax cost of debt: the credit rating (if available), the current yield on the company's bonds, or interest expense divided by total debt from the financials. With no rating, the analyst still has the other two. The pre-tax figure is then adjusted for tax:

```
After-Tax Cost of Debt = Pre-Tax Cost of Debt × (1 - Tax Rate)
```

The after-tax figure is the one that enters the skill's weighted average cost of capital (WACC).